**Q: When the Brand Voice plugin hits something ambiguous in our brand materials, I assume it just hands us the question with no opinion?**

No. In Tribe AI's Brand Voice plugin for Claude Cowork, the guideline template's usage notes say, "Every open question must include an agent recommendation." An open question is an item raised for team discussion, and it carries three fields: what was found (a description of the ambiguity), an agent recommendation (the suggested resolution), and the specific decision needed from the team.

```markdown
1. **[Question Title]**
   - What was found: [description of ambiguity]
   - Agent recommendation: [suggested resolution]
   - Need from you: [specific decision]
```

Your team still makes the decision, with a proposed resolution in front of it.